**`user.custom_tool_result` in Claude Managed Agents (Python)**

The `user.custom_tool_result` event carries a custom tool's output back to a Claude Managed Agents session. A custom tool is one that your own client code executes. With the Anthropic Python SDK, the event goes in the `events` list of `client.beta.sessions.events.send`, a method in the SDK's beta namespace, together with the session's ID.

```python
client.beta.sessions.events.send(
    session_id=session.id,
    events=[
        {
            "type": "user.custom_tool_result",
            "custom_tool_use_id": "sevt_abc123",
            "content": [{"type": "text", "text": "All 42 tests passed."}],
        }
    ],
)
```